The head of product at a small education startup notices that his two product managers spend most of the week collecting figures and customer comments, with little time left for choosing what to build. He asks what would change about their role if the collecting were handled for them.

Anthropic reports an answer from its own product team in the guide "How teams at Anthropic use Claude Cowork": "The PM's job shifts from gathering to deciding." The shift depends on plugin stacking, meaning that the team layers the productivity, data, sales and product plugins in the same Claude Cowork session. With those in place, Claude retrieves the usage numbers, brings up the customer feedback that applies, and drafts the product requirements document (PRD) in the team's own structure. Since Claude does that gathering and drafting, Anthropic says, the product manager's work moves to the decisions.